The k12-check-for-understanding skill, in Anthropic's GitHub repository anthropics/k12-teacher-skills, lists four recurring sources of a second defensible answer in a math multiple-choice item and says they are worth checking directly. They are factor order, equivalent forms, a right verdict reached by invalid reasoning, and rounding, units or unstated precision. The list accompanies Gate A, the skill's test that each item has exactly one answer a student could defend.